# Questions and answers: when a Claude Code setting doesn't stick

**How do I turn off the one-line tips under the spinner?**
Set `spinnerTipsEnabled` to `false`, for example in your user file `~/.claude/settings.json`. Claude Code then stops showing the tips while Claude works, unless a source with higher precedence sets the key to `true`.

**I did that, but one session showed tips anyway. Why?**
Check how the session was launched. A command such as the following overrides every file other than managed settings:

```bash
claude --settings '{"spinnerTipsEnabled": true}'
```

The effect is limited to that session. No file is modified, and your `false` applies again next time.

**Can `--settings` beat my organization's value?**
No. Managed settings, which an organization deploys, override the `--settings` flag along with user, project, and local settings. If they set `spinnerTipsEnabled` to `true`, the fix is to ask your administrator for a change. `/status` tells you which managed source is in effect.

**Does the higher level always win?**
A few security keys are exceptions, because Claude Code honors their restrictive value from any file. When a project sets `disableClaudeAiConnectors` to `true`, a different value at another level does not switch it off.

**Where do I begin if none of this explains it?**
Run `/status` and read which files loaded. An ignored value has one of three causes. Another source sets the key: a higher-level file, `--settings`, a managed source, a flag, an environment variable, or a strict security value. The file you edited isn't able to set that value. Or the file failed to load because it contains invalid JSON or a rejected value.